**Bearer, Basic, and Body parameter credential types in Claude Tag**

**Bearer**, **Basic**, and **Body parameter** are three choices in the **Credential type** field of a Claude Tag custom connector, which gives Claude its own credential for a service missing from the **Add a connector** list. **Bearer** is for API keys and OAuth bearer tokens, and it suits most SaaS REST APIs. **Basic** is for HTTP Basic authentication. **Body parameter** is for a token that the API expects in the request body or the query string instead of in a header.